Mateo is moving his bakery-ordering Model Context Protocol (MCP) server, written with the TypeScript SDK and Express, from his laptop to a hosted machine. Requests to the public name are rejected, and crashes send full stack traces to callers.

His server still listens only on localhost and refuses any other `Host` header. To deploy it, Mateo should:

1. Pass `host`, `allowedHosts` and `allowedOrigins` to `createMcpExpressApp`.
2. Write both lists as host names without a scheme or port, such as `mcp.example.com`.
3. Change the address given to `app.listen`.
4. Set `NODE_ENV=production` so that Express doesn't send stack traces to clients.

No browser-based client connects to his server, but he shouldn't leave `allowedOrigins` out. He should pass an empty list, because the SDK doesn't check the `Origin` header without it. Clients must also reach the server over HTTPS.